The text editor tool, which lets Claude view and modify text files through the Claude API, lists code debugging and code refactoring among its example uses. In debugging, a supported model such as claude-opus-5-6 identifies bugs and fixes them, and the range covers syntax errors as well as logic issues. In refactoring, the model makes targeted edits intended to improve how the code is structured, how readable it is and how well it performs.